Wen saw a friend get a formatted recipe card from Claude. On her own desktop app, with web search already enabled, she asked "Do you know any chocolate chip cookie recipes?" and received paragraphs. Now she is hunting for a special command.

She doesn't need one. Visual content in Claude takes no special action, because Claude decides from the question whether a visual response is appropriate. Asking naturally is enough.

When the answer comes as text and a visual was wanted, rephrasing can help. Wen can ask for the thing itself: "Show me a recipe for chocolate chip cookies." If she tries this on her phone, rewording won't produce a card, because visual recipe cards appear on web and desktop only and Claude for iOS and Android gives recipes as text.